**Q: My QuickBooks connection in Claude is labeled "[Retiring] Intuit QuickBooks." I figured that's just a rename and I can leave it alone. Am I wrong?**

You do need to act. According to the Intuit QuickBooks listing on claude.com, "[Retiring] Intuit QuickBooks will be deprecated in January." The listing tells anyone using [Retiring] Intuit QuickBooks to connect Intuit QuickBooks, the one without the "[Retiring]" label, in order to migrate and keep using QuickBooks in Claude. Connecting Intuit QuickBooks from the Claude marketplace is the migration step that the listing gives.